# The Shape of a Zoom Team Chat Message Card

Anthropic's knowledge-work-plugins repository on GitHub includes a partner-built Zoom plugin. Inside that plugin's team-chat skill is a file titled Message Card Components Reference, which documents how to build rich interactive messages for chatbots in Zoom Team Chat.

According to the reference, every chatbot message follows one structure. The outer object has a `content` key. Within `content`, the `head` is optional and supplies a title through `text` and a subtitle through `sub_head`, which is itself an object with a `text` field. The `body` is an array of components, and each component declares what it is in a `type` field.

```javascript
{
  "content": {
    "head": {
      "text": "Title",
      "sub_head": { "text": "Subtitle" }
    },
    "body": [
      { "type": "message", "text": "Content" }
    ]
  }
}
```

The components that can go in `body` fall into four categories. Text components are `message`, `header` and `styled_text`. Interactive components are `actions`, `dropdown` and `form_field`. Layout components are `section`, `fields` and `divider`. The media category has one member, `attachments`.

The three text components differ in how they treat their words. A `message` carries plain text. A `header` carries title text and accepts an optional `style` object. A `styled_text` component carries text with markdown-like styling written into the string.

```javascript
{ "type": "message", "text": "Hello, this is plain text" }

{
  "type": "header",
  "text": "Main Heading",
  "style": { "bold": true, "italic": false }
}

{ "type": "styled_text", "text": "**Bold** *italic* `code`" }
```

The names `head` and `header` are similar but refer to different things. The first is a key of `content` that sits beside `body`, while the second is a component type placed inside the `body` array.